A security lead at an insurance software company wants to tighten how staff authenticate in Claude Code. The managed settings file already supplies an LLM gateway key, and she is about to add a line that pins everyone to the company's organization at login, reasoning that an extra restriction can't hurt.

That line would lock developers out. Three keys must stay out of Claude Code managed settings whenever a gateway credential is in use: `forceLoginMethod`, `forceLoginOrgUUID`, and `forceLoginGatewayUrl`. Setting `forceLoginMethod` or `forceLoginOrgUUID` to any value at all blocks `ANTHROPIC_API_KEY`, `ANTHROPIC_AUTH_TOKEN`, and `apiKeyHelper` at startup. Those are the three ways to supply a gateway key, so developers can't proceed.

She leaves the forced-login keys out and keeps the file as it was, with `ANTHROPIC_BASE_URL` in the `env` block and the `apiKeyHelper` command beside it.